Events and a finished message can both come from the same streaming request in the Claude API Rust SDK. The choice is made when the stream is opened, by one extra method call in the chain. Reading left to right, the request is described with `create_stream(params)`, the extra call follows, and only then is the expression awaited. That middle call is `accumulate()`, and it makes the stream build the final message while events are delivered.

```rust
let mut stream = client
    .messages()
    .create_stream(params)
    .accumulate()
    .await?;
```